`CHATBOT_PORT` and `TEAMCHAT_PORT` are the constants holding the two ports in the Zoom Rivet multi-client pattern, an example in the Zoom plugin of Anthropic's knowledge-work-plugins repository. The pattern's operational notes assign a setup task to each. Chatbot events are to be subscribed to the `CHATBOT_PORT` endpoint, and the Team Chat OAuth install flow is to be completed against `TEAMCHAT_PORT`. With the fallback values, those ports are 4001 and 4002 respectively.